**Decision guide: limiting what Claude does through the local GitHub connector**

Claude Desktop on third-party inference bundles github-mcp-server and runs it locally for a `managedMcpServers` entry with `server` set to `github`. Several controls narrow its reach, and the right one depends on the goal.

**Sessions must be read-only.** Set `readOnly` to `true`. It is the broadest control: all write tools are removed from the server, and Claude never sees them. Don't count on the OAuth scope alone. With a client ID, the default `repo` scope grants both read and write access to the repositories the user can reach, so a broad scope should be paired with `readOnly` or a restrictive `toolPolicy`.

```json
{
  "name": "GitHub",
  "server": "github",
  "clientId": "OAUTH_APP_CLIENT_ID_FROM_STEP_1",
  "toolsets": "context,repos,issues,pull_requests",
  "readOnly": true
}
```

**Only some areas of GitHub should be exposed.** Use `toolsets`, which picks the github-mcp-server tool groups to register. An admin can offer repositories and pull requests while leaving out, for example, the Actions tools.

**One tool needs its own rule.** Use `toolPolicy`, the most specific field, which locks the approval state tool by tool.

**The token itself should be able to do less.** Request a narrower `scope` list, which requires `clientId`, or use a GitHub App with minimal permissions. A GitHub App takes its permissions from its registration and ignores `scope`.

**Users shouldn't copy repository files into projects.** Claude Desktop 20.12914.0 or later offers that feature. To turn it off, set `get_file_contents` to `"blocked"` in the entry's `toolPolicy`. The cost is that Claude can then no longer read files in repositories either.